Kenji inherited dozens of alerts when he took over reliability work at an online school. Several have not fired in months. He cannot tell whether the services are healthy or the alerts themselves broke at some point without anyone noticing.

The Bronto connector addresses this doubt. It lets Claude health-check existing monitors to spot ones that have silently stopped working. A monitor in Bronto is what catches a problem automatically, so one that has quietly failed leaves that problem uncaught. With the connector added to Claude and signed in with his Bronto login, Kenji can ask Claude to health-check the team's monitors and tell him which have stopped working. The connector's tool list includes `search_monitors` and `validate_monitors`.